Confirming that outputs match is the check common to every route for modernizing a legacy system: the old version and the new one are run side by side. There are three such routes once Claude has mapped the system, namely a rebuild on a modern architecture, a module-by-module port, and an in-place upgrade. This set of options is laid out by Anthropic in "The AI investment firm," its guide for investment firms.